Claude Opus 5.6 and Claude Sonnet 5.6 deliver each thinking summary, which is a summary of Claude's thinking, in one piece. The summary arrives when its thinking block finishes and is not streamed. Response text is handled differently on these two models and still streams. Anthropic described this behavior in a changelog entry dated Dec 21, 2026.